**Q: Say I'm a marketer and I hand Gradial a Figma file or a Jira ticket. What happens next, and where does Claude come in?**

When a marketer assigns a task in Gradial, its orchestration engine breaks the task into subtasks. Examples of such tasks are building a landing page from a Figma file, executing a content update from a Jira ticket, or creating page variants for experimentation. Claude operates within that engine and, according to Anthropic's case study on Gradial's use of Claude Opus 4.7, often handles the work that requires detailed instruction-following. That means authoring content into specific CMS (content management system) components while respecting governance constraints and design system specifications. Gradial is multi-model, so each subtask is routed to the best-fit model.